**Q: My feature is about half finished and I haven't tested it yet. Should I go ahead and fire off `/commit-push-pr` to save my progress?**

The README for Anthropic's Commit Commands Plugin for Claude Code advises waiting. Its best practices say to use `/commit-push-pr` when you are ready to create a pull request (PR), and to ensure first that all your changes are complete and tested. For work in progress, the README points to `/commit`, which it recommends for routine commits during development. Once the feature is finished and you do run `/commit-push-pr`, one task remains for you: the README says to review the generated PR description and edit it if needed.